**Serving a remote MCP server with one transport per request**

For remote access, every POST to `/mcp` gets its own transport, made with `new StreamableHTTPServerTransport({ sessionIdGenerator: undefined, enableJsonResponse: true })`. The route handler, on an Express app using `express.json()`, then runs three steps in order:

```typescript
res.on('close', () => transport.close());
await server.connect(transport);
await transport.handleRequest(req, res, req.body);
```

The first line arranges cleanup, the second connects the server, and the third passes along the request and its parsed body. This streamable HTTP pattern is the `runHTTP` function in Anthropic's mcp-builder Node/TypeScript MCP guide, which applies only to projects that already depend on SDK v1.